A finance analyst is particular about his task list and asks whether refreshing it several times a day will fill it with entries he never approved or strip out the links back to his tracker.

The notes of the `update` skill in Anthropic's productivity plugin address both points. The skill instructs Claude: "Never auto-add tasks or memories without user confirmation". It also says that external source links are preserved when available. On frequency, the skill describes itself as "Safe to run frequently" and gives the reason that it "only updates when there's new info". So he can run `/productivity:update` often and confirm additions himself. If he chooses the deeper scan of chat, email, calendar and docs, `/productivity:update --comprehensive`, he should expect to take part, since that mode always runs interactively.